**The end-to-end smoke test for a Claude Code self-hosted environment**

The end-to-end smoke test is a script, run from CI, that drives one complete Claude Code session against a test environment. It creates a session, reads Claude's reply, sends a follow-up message, and reads the second reply. The loop verifies three things: the runner image that cloud sessions run on, git access, and any custom tools. Run it before rolling a new image to the production environment. Self-hosted environments are in public beta on Team and Enterprise plans.